**Reading back through a live transcript**

An earlier tool call in a Claude Managed Agents session can be reviewed while the agent keeps working. Page Up scrolls back and pauses following, Page Down moves forward, and End resumes following. To reveal the call's input and result, together with token usage and status events, press Ctrl+O, which also hides them again. These controls are part of the terminal view of `ant beta:sessions connect` in `ant` CLI 1.32.0 or later, where `-v` (`--verbose`) shows that detail from the start.